Staring at an empty file, a mobile developer named Aiko knows what her new Claude Code slash command should accomplish but has no idea how to structure the directions Claude will follow once someone runs it.

A minimal outline appears in the example-command skill, part of the example-plugin in Anthropic's anthropics/claude-plugins-official repository. Its `SKILL.md` gives Claude three steps for when the skill is invoked:

```
When this skill is invoked:

1. Parse the arguments provided by the user
2. Perform the requested action using allowed tools
3. Report results back to the user
```

The arguments are what the user types after the command name. The example's frontmatter, the settings block at the top of the file, pre-approves tools with `allowed-tools: [Read, Glob, Grep, Bash]`. Aiko keeps the order of parsing, acting and reporting, and rewrites the second step to describe her own task.